Some programmers at a payroll software company use Claude Code in a terminal, others in an IDE extension, and one team routes it through Amazon Bedrock. A tooling engineer building a searchable log of coding conversations wants to know whose work will be in it.

The Compliance API local session endpoints at `/v1/compliance/apps/sessions/local` return Claude Code sessions that ran on the user's machine, whether in the terminal, Claude Desktop, or an IDE extension. Responses label them `claude_code` in the `product_surface` field, and coverage is stable. Capture applies while users are signed in with their Claude Enterprise account.

The Bedrock team will be absent. Sessions run through a third-party cloud platform such as Amazon Bedrock, Claude Models on Google Cloud (Google managed), or Microsoft Foundry are not returned, and neither are sessions authenticated with a Claude Console Developer API key.